On Claude Platform, vision means Claude reading images that a developer supplies as input. Its support status is "Always on" in the Messages API, and Claude Managed Agents carries that same "Always on" status. Every Claude model has the capability, including `claude-opus-5-6`, `claude-sonnet-5-6` and `claude-haiku-5-5`. A developer therefore skips any activation step and simply includes images, which the API takes as `image` content blocks. Individual cloud platforms can still restrict image source types and sizes.